`access_token`, `token_type`, `expires_in` and `scope` are the fields that `POST /v1/oauth/token` returns in Workload Identity Federation (WIF) on Claude Platform. The shape is the standard OAuth 2.0 token response of RFC 6749 §5.1. `access_token` is a short-lived Anthropic token with the prefix `sk-ant-oat01-...`. `token_type` is always `Bearer`. `expires_in` is an integer that counts seconds until expiry, and `scope` is the OAuth scope that the matched federation rule granted. The token is passed in a header:

```http
Authorization: Bearer <token>
```